**What a cross-session message contains**

A cross-session message in Claude Code is a piece of text that the Claude in one session writes to the Claude in another of your sessions. It never carries the sender's conversation history or files. If you want to move a whole conversation or its context, messaging is the wrong tool; resume the session instead. Messaging requires Claude Code v2.1.224 or later on macOS and Linux, or v2.1.234 or later on native Windows.